Every time Hana edits the prompt behind her company's support-reply tool, she reads a handful of answers by eye and guesses whether things improved. She wants a repeatable way to measure it.

Measuring prompts is the subject of the "Prompt evaluation" section in the Claude Academy course "Claude with Google Cloud's Vertex AI". An eval is a test of how well a prompt performs. After an opening lesson called Prompt evaluation, the section moves through A typical eval workflow, Generating test datasets and Running the eval. Two lessons on scoring follow: Model based grading and Code based grading. Hana can take the section at academy.claude.com and check her understanding with the quiz on prompt evaluation at its end.